**Q: I connected our Slack workspace to Claude, and now it keeps messaging me with channels it thinks it should be in. Is it popping into those channels to check them out? And can I make the messages stop?**

Those are the Claude Slack app's weekly suggestions. Roughly once a week, it sends a direct message to the person who connected the workspace, listing public channels it could be added to. You can stop the suggestions from any of those messages.

Claude doesn't join a channel in order to evaluate it. It chooses what to suggest from the names, topics and purposes of public channels, and from public-channel search.